**Do async tools cost more input tokens than ordinary tool results, and does formatting play a part?**

They cost somewhat more, and line count matters. On the Claude Messages API, an async call gets a `tool_result` with `status: "running"` first and a late result when the work is ready. The API adds short text of its own to both kinds of result, and that text counts toward input tokens. In a late result, it also adds one or two tokens for each line of your output, so 50 lines of test output add 50 to 100 tokens. Your application doesn't write this text and doesn't parse it. For a tool that returns in seconds, an ordinary result is simpler, because a later result usually costs another request and a response.